Claude already rewrites the build scripts of a mobile puzzle game when they break. Now the developer wants it to run those scripts as well, and he assumes this takes a second, separate integration.

It does not have to. The text editor tool, with which Claude views and modifies files on Claude Platform, can be used alongside other Claude tools, such as the bash tool for running shell commands. Two checks apply when combining them. First, the tool version must match the model in use. Second, the budget has to account for the additional token usage of every tool included in the request. The text editor's share with `text_editor_20250728` is 974 input tokens on Claude 4.7 and later models and Claude Mythos Preview, or 745 on Claude 4.6 and earlier. The other tools' additional tokens come on top of that.